**Q: I'm an Owner of our Claude Enterprise organization. If I turn off "Email updates from Anthropic," will my own updates stop? And what about a teammate whose custom role has Owner access?**

Yours won't stop, but your teammate's will. The setting, which controls Anthropic's emails to members about new features, tips, and occasional offers, has no effect on updates sent to Owners and Primary Owners. Members with a custom role are treated differently: they are affected even when that role includes Owner access. Your teammate can change the setting and is still subject to it.

Emails about running the organization are also outside its scope. Owners, Primary Owners, and admins keep receiving those whether the switch is on or off.